**"Automatically approve" mode and Microsoft 365 write actions**

"Automatically approve" mode lets Claude carry out Microsoft 365 write actions, such as sending an email or changing a calendar event, without asking you. Two things still bring up a prompt: an automated check flagging the action as risky, or your organization requiring approval. That check isn't a guarantee, because it can miss risky actions. To approve each action yourself, use Manual, or set the tool's permission to "Always ask" where that option is available.